**It's only an icon. Images can't run code, so why would my MCP client need to sanitize them?**

Some image formats can contain code. The Model Context Protocol specification (2026-07-28) warns that an icon payload MAY include executable content, for example an SVG with embedded JavaScript or extended capabilities. Anything that consumes MCP icon metadata must therefore be cautious when it fetches icons and when it renders them. Two optional defenses are permitted: you MAY disallow specific file types, or you MAY sanitize icon files before rendering. If you block types, remember that clients which render icons must still support PNG and JPEG, whereas SVG support is only recommended.